CLAUDE.md in the anthropics/launch-your-agent repository sets a routine for testing the `launch-your-agent` Claude Code skill. During a test, every friction point and every missing instruction is logged. Fixes to SKILL.md and its references are made in the repo copy, which is then re-synced to `~/.claude/skills/`. Test-run logs and outstanding follow-ups do not belong in CLAUDE.md; they are kept in the untracked file `CLAUDE.local.md`.